**Q: What table layout does the anthropics/healthcare fraud-detection skill expect claims in?**

A: It expects the skill's canonical schema, defined in this file:

```
${CLAUDE_PLUGIN_ROOT}/skills/fraud-detection/claims-schema.sql
```

Six tables make up the schema: `claims`, `claim_lines`, `claim_dx`, `members`, `enrollment` and `inpatient_stays`. The skill's LOAD-CLAIMS guide, which covers mapping a payer's raw claims into this layout, calls the file "the contract" and instructs Claude to read it first, before discovering the payer's data or proposing any mapping. Whatever form the payer's claims arrive in, these six tables are the target they are mapped into.